**Q: `unauthorized_client` from `https://auth.claude.com/v1/oauth/token` during Linked billing. Cause?**

Look at your app's setup. In Linked billing, the beta Claude Platform OAuth feature for charging Claude API requests to a customer's organization, the code exchange usually returns `unauthorized_client` for one of three reasons. The app may lack an operator service account, which is the account your back end sends requests as. It may lack a default workspace. Or that workspace may be archived.

An app set up for Linked billing needs client authentication, an operator service account, and a default workspace, so confirm each is in place. A wrong redirect URI, a wrong verifier, or an expired code produces a different error, `invalid_grant`.